**After a refusal from Claude Sonnet 5.6, the thinking block had no summary. Bug?**

*It was a plain non-streaming call with `display: "summarized"`, so I figured I'd get whatever reasoning happened before it stopped.*

That's expected. On Claude Sonnet 5.6 and Claude Opus 5.6, the summary for a `thinking` block arrives only after the reasoning in that block ends. When something cuts the reasoning off first, the block comes back without a summary. A refusal does this, and so does an error or a limit such as `max_tokens`.

Non-streaming requests get no exception, because the rule holds whether or not you stream. Handle the refusal, error or limit itself, and let your code accept an empty `thinking` field for the interrupted block.